`This credential's organization is not allowed from this sandbox or network.` starts the 403 that the Claude API returns when a memory store, memory or memory version request from a `limited` Claude Managed Agents cloud sandbox (beta) fails because another organization owns the key. Other requests of these kinds that make a change get a different 403, which starts with `Requests sent from a sandbox with restricted network access are not allowed to create, change or delete memory stores or memories.` Either error is fixed by moving the call out of the sandbox.